How long Anthropic keeps data from a Claude Console organization, zero data retention included, falls under data retention. A question about place needs another topic. To set the location in which Claude's inference runs and the location in which data is stored, an administrator of an organization building with the Claude API turns to data residency.